**Security** in the Claude Console (platform.claude.com/settings/security) is the page where a Claude Platform organization finds its **IP allowlist** toggle. The matching page for a Claude Enterprise organization is **Organization and access**, listed under **Organization settings** in claude.ai. The toggle controls IP allowlisting, a beta feature that accepts covered requests only from IP ranges the organization has listed. Turning the toggle on has no effect by itself, because nothing changes until you save.